Outcomes, the rubric-graded goals of Claude Managed Agents (beta), are not meant for individual answers. A Q&A agent, support agent or solver should use plain `user.message`, with no outcome per answer, no checker agents and no re-check loop in the client. That holds however much accuracy matters. The boundary is whether a request turns into its own deliverable. A PR per issue does, so that request gets an outcome in its session. A reply or a short answer does not.